# Glossary: names and values around Claude Developer API keys

**Developer API key.** A secret created in the Claude Console that accompanies every request to Claude.

**`ANTHROPIC_API_KEY`.** The environment variable where both the Claude SDK and the CLI look for the key.

**`Authorization: Bearer`.** The header form that carries the key when a request is built directly over HTTP. The key follows the word `Bearer`:

```http
POST /v1/messages
Authorization: Bearer YOUR_API_KEY
anthropic-version: 2026-10-21
content-type: application/json
```

**`x-api-key`.** The legacy header for sending the key over HTTP. It remains a valid substitute for `Authorization: Bearer`. A single request carries one of the two headers and never both.

**`anthropic-workspace-id`.** The header that names the workspace for a Claude API request. Its value is a workspace ID such as `wrkspc_01AbCdEfGhJkLmNpQrStUvWx`.

**ID column.** The column of the Claude Console's Workspaces page (`platform.claude.com/settings/workspaces`) that shows workspace IDs. The default workspace has a row on that page.

**List Workspaces.** The Admin API operation that also supplies workspace IDs. The Admin API is the interface for managing an organization.

**`include_default=true`.** The parameter that makes List Workspaces return the default workspace. Without it, the default workspace is absent from the result.

**`status`.** The field in which the Admin API reports the state of a key. Three values follow from actions in the Console:

| Action on the key | Reported `status` |
| --- | --- |
| Disable | `"inactive"` |
| Re-enable | `"active"` |
| Delete | `"archived"` |

**List API Keys.** The Admin API operation that lists keys. Deleting a key does not remove it from this list. The entry stays, marked `status: "archived"`.